**Form Submissions (Chatbot API): an example in the Zoom plugin**

"Form Submissions (Chatbot API)" is an example in the team-chat skill of the partner-built Zoom plugin, a Claude plugin for planning, building and debugging Zoom integrations. It lives in the GitHub repository anthropics/knowledge-work-plugins at `partner-built/zoom-plugin/skills/team-chat/examples/form-submissions.md`. The example explains that with the Zoom Chatbot API, forms placed inside cards can collect input from users. What a user submits arrives via webhook, meaning the submission is delivered to the integration as an incoming event.